**Decision guide: matching a job to a Claude Code routine**

Routines are Claude Code automations that are configured once and run on a schedule, from an API call, or in response to an event. Anthropic says that before their April 14, 2026 research preview, developers automating with Claude Code managed cron jobs, infrastructure and tooling like MCP servers themselves; routines instead ship with access to the user's repos and connectors. The patterns below are ones Anthropic reported among early users.

**Is Claude Code the thing being automated?** If the project is a cloud-hosted agent built on the Claude Platform instead, scheduled deployments in Claude Managed Agents supply the same run-on-a-schedule behavior.

**Does the work recur by the clock?** A scheduled routine fits. Backlog management triages new issues each night, labels and assigns them, and sends a summary to Slack. Docs drift goes through merged PRs weekly, flags docs referencing changed APIs, and opens update PRs.

**Does another system know when to start?** An API routine fits. With deploy verification, the CD pipeline posts after every deploy; Claude smoke-checks the new build, looks through error logs for regressions, and posts a go/no-go to the release channel. With feedback resolution, a report arrives from a docs feedback widget or internal dashboard, and Claude opens a session against the repo with the issue in context and drafts the change.

**Does the work follow a pull request?** A GitHub routine fits. In a library port, each PR merged to a Python SDK is ported to the parallel Go SDK in a matching PR. Bespoke code review runs the team's own security and performance checklist when a PR opens, leaving inline comments before a human reviewer looks.